Splitting a Claude prompt into sections that are cached separately raises a billing question: does each split point cost money? It does not. Charges arise from cache writes, cache reads and uncached input tokens, so the amount paid is tied to which content gets stored and reused. The number of markers is not a billed quantity. Those markers, which exist to let parts of a prompt be cached independently, are prompt caching breakpoints set with `cache_control`.